Elena's Claude Code plugin depends on a package that compiles a native module during `postinstall`. On users' machines the package is present in `node_modules`, yet the compiled part is missing.

This is deliberate. Claude Code constrains its automatic dependency install so that no code from the plugin or its packages executes during it. The install passes `--ignore-scripts`, which keeps `preinstall`, `install` and `postinstall` scripts from running. Dependencies that build native modules in those scripts download but don't compile.

Publishing the plugin through an npm source doesn't get around this. Claude Code fetches an npm-source plugin before the dependency install, and none of that package's own install scripts run during the fetch. For a package that needs its lifecycle scripts to build, Elena should install it from a hook into the plugin's persistent data directory, `${CLAUDE_PLUGIN_DATA}`.